The Admin API on Claude Platform manages an Anthropic organization programmatically. Its scope covers members and roles, invites, workspaces and workspace members, API keys, service accounts, workload identity federation (WIF) and customer-managed encryption keys (CMEK), along with rate limit reports and usage and cost reports. It does not send messages to Claude. User profiles for end customers are also outside it and belong to the separate User Profiles API.